Procurement at a veterinary clinic chain asks the developer of its appointment-notes assistant two things: who sends the invoice, and where the official price list is. The team hasn't picked a cloud yet, and the answers depend on who operates the platform.

Amazon Bedrock and Claude Models on Google Cloud (Google managed) are partner-operated, meaning that the cloud provider invoices the customer. Their official prices are on the providers' own pages: aws.amazon.com/bedrock/pricing/ for Bedrock and cloud.google.com/vertex-ai/generative-ai/pricing#claude-models for the Google-managed offering.

Claude Platform on AWS and Claude in Microsoft Foundry belong to a different group. They are Anthropic-operated cloud platforms billed through a marketplace: AWS Marketplace for the first and the Azure Marketplace for the second. "We use AWS" therefore doesn't answer procurement's question, because Bedrock is partner-operated and Claude Platform on AWS is Anthropic-operated.